**Q: I saw a webinar called "Claude in Microsoft Foundry: Building agents for production." Is it an intro for people who have never built with Claude?**

No, it is aimed at people further along. "Claude in Microsoft Foundry: Building agents for production" is an on-demand webinar on claude.com, and its intended audience is developers and architects who are past the experimentation stage and ready to move a Claude-powered agent into production on Azure. The session focuses on building for production. Its featured speakers are Caroline Matthews, who works in Applied AI at Anthropic, and Keiji Kanazawa, a Principal PM at Microsoft.